Four preserved-thinking break names can follow a model switch on the Claude API: `system_rerendered`, `tool_set_changed`, `tool_schema_changed` and `predecessor_missing`. The switch alone never fails the prefix check, which verifies that the conversation before a `thinking` block is unchanged. The breaks come from what the harness alters at the switch. A prompt or tool list re-rendered and kept afterward, such as a fallback banner or a prompt keyed to the last responder, is one trigger. Stripping thinking blocks at the moment of the switch is the other.